A ski resort's Python lift-pass assistant appends to a list and uploads all of it each turn. A message thread, the Messages API beta that stores the conversation on the server, removes that upload. With `anthropic` 2.2.0 or later:

```python
import anthropic

client = anthropic.Anthropic()

thread = client.beta.messages.thread(
    model="claude-opus-5-6",
    max_tokens=16000,
    cache_control={"type": "ephemeral"},
    system="You help guests choose lift passes.",
    unsupported_request_behavior="continue_unthreaded",
)

thread.send({"role": "user", "content": "We are a family of four."})
reply = thread.send({"role": "user", "content": "Which pass suits three days?"})

for block in reply.content:
    if block.type == "text":
        print(block.text)
```

Building the helper makes no network request. The first `send` creates the thread, and the second continues it. The answer sits in the reply's `content` blocks of type `"text"`. `cache_control` is optional and caches each turn, while `continue_unthreaded` sends without `thread` if the API refuses threads.